An application with its own retry logic may want the Anthropic PHP SDK to stop repeating Claude API requests, which it otherwise does up to two times for certain errors. Setting the count to zero on the client turns the repeats off for every request:

```php
use Anthropic\RequestOptions;

$client = new Client(requestOptions: RequestOptions::with(maxRetries: 0));
```

A single call such as `$client->messages->create(...)` can instead receive its own count through `requestOptions: RequestOptions::with(maxRetries: 5)`. Both forms use the same request option, `maxRetries`.